**Background deletion in Claude Tag channel removal**

Background deletion handles most of what a Claude Tag channel removal erases. At the moment of confirmation, the channel's settings and its Bundle attachments are already gone. The other deleted data, such as sessions, memory, and routines (scheduled tasks), goes afterward in the background. Bundles and their contents fall outside the deletion entirely, since only the channel's attachments to them are removed. This applies to the Claude Tag API, in beta and available only to Claude Enterprise organizations.